Ingrid develops software for a shipping broker and wants her agent to call the company's rates service from bash. She runs sessions with the Vercel self-hosted sandbox quickstart from `anthropics/claude-quickstarts`, and she needs to know which outside addresses the agent's machine is permitted to reach.

Outbound traffic, or egress, is governed by the Vercel Sandbox's network policy. As shipped, that policy allows the Anthropic API host and `registry.npmjs.org`. The rates service is neither, so Ingrid has to add its host herself. The place to do it is `Sandbox.create()`, the call that the webhook function `api/webhook.ts` makes when it creates a sandbox for a claimed session. The same step applies to any other host that the agent's tools need. She then redeploys the function:

```sh
vercel deploy --prod
```